**What adoption numbers does Claude's connector dashboard give?**

Three of them: active users, total tool calls, and directory rank over time. They make up the adoption part of the dashboard that Anthropic announced on June 8, 2026, as a public beta for connectors published in the Claude connector directory. Directory rank refers to the connector's place in that directory, and the dashboard tracks it over time. Adoption is one of three groups of metrics. The other two are health, which includes error rates and latency, and usage by product, which shows tool calls in Claude, Claude Code, Cowork and more.